A freelance video editor is building an ad out of three generated clips and wonders whether to caption each clip as it finishes or wait until they are joined. The auto-subtitle reference of the QuickDesign skill, found in the anthropics/claude-plugins-community repository, answers that for Claude: do not subtitle the pieces one by one. Claude is told to concatenate the segments first and run `quickdesign video subtitle` once on the final joined file. Captioning the whole video keeps the timing continuous, so the captions do not restart at each cut between segments.

With the joined video saved as `final.mp4`, the call is:

```bash
quickdesign video subtitle ./final.mp4 -o ./final-subbed.mp4 --wait
```

The reference also has Claude list this subtitle step as its own cost line in the plan summary, priced on the length of the final concatenated video.